Picture a script that lists workspaces without trouble and is then refused with `403` when it updates a channel's settings through the Claude Tag API (beta, Claude Enterprise organizations only). One possible reason is that its key was given `read:claude_tag`, which covers reads, but not `write:claude_tag`, which a change requires. The same refusal meets a read attempted without the read scope. In both situations the error code is `api_key_scope_missing`, and the remedy is a key with the scope that the endpoint needs.